**Scope failures on billing connections (Claude Platform OAuth, beta)**

Refreshing the tokens of a `billing:attribution` connection, which bills a customer's Claude organization, fails if the request carries `scope`. Asking for a scope that your app isn't permitted to use fails as well. A third failure follows the removal of `billing:attribution` from the app, and an authorization code exchanged in that state is consumed even though the exchange is refused. `auth.claude.com` reports each of these situations with the error `invalid_scope`.